# Troubleshooting: "XML parsing error: mismatched tag" in an LLM judge

**Where it appeared.** The Claude Cookbook guide "Retrieval augmented generation" (July 2, 2024) evaluates a retrieval augmented generation (RAG) pipeline in Python with a judge model. In its recorded run, with Claude 3 Haiku generating answers and Claude 3.5 Sonnet judging them, question 13 logged this line:

```text
ERROR:root:XML parsing error: mismatched tag: line 9, column 2
```

**What the parser expects.** The judge checks a Generated Answer against a reference Correct Answer and returns a `<content>` element with two children: `<explanation>` for its reasoning, and `<is_correct>` holding `true` or `false`.

**What the verdict contained.** The question concerned combining XML tags with chain-of-thought prompting, where Claude explains its thinking step by step. The reference described tags like `<thinking>` and `<answer>` and gave a sample instruction: "Before answering, explain your reasoning step-by-step in <thinking> tags". Claude 3.5 Sonnet quoted those names literally in its explanation, as this excerpt shows:

```text
<content>
<explanation>
... The correct answer specifically mentions using tags like <thinking> and <answer> in combination with chain of thought reasoning ...
</explanation>
<is_correct>false</is_correct>
</content>
```

Neither quoted tag has a closing partner. Strict XML requires every opened element to be closed, so text of this kind is not well formed even though a person can read the verdict easily.

**How to check your own run.** Print the raw verdict for the failing question and look inside `<explanation>` for angle-bracket names that are never closed. Expect the risk whenever the evaluated topic is XML tags themselves. In the recorded run the loop carried on to question 14 after logging the error.